**The OpenAlex plugin for Claude is just one search skill, right?**

No, the OpenAlex plugin in the Claude marketplace includes three skills, each for a different job. The first, check-references, compares a reference list or citations against OpenAlex and flags problem entries. The second, literature-search, finds scholarly papers on a topic and reports the exact query behind the results. The third, research-landscape, maps who works on a research topic and how output has grown. All three draw on OpenAlex, which the plugin's listing calls the free and open index of the world's scholarly research.